**Q: We want team-level budgets on our LLM gateway, and that needs each user's groups. Is there a Claude Desktop setting that adds group info to the sign-in token?**

Claude Desktop has no such setting. With gateway single sign-on, the app passes your identity provider's token to the gateway verbatim. It never adds, removes, or rewrites claims, which are the fields inside the token that describe the user.

Add the `groups` claim, or any other extra claim, on your identity provider's authorization server so that the issued token already carries it.

What Claude Desktop does control is which scopes it requests. To ask for a non-default scope, set `scopes` in the `inferenceGatewayOidc` configuration key. If you set `scopes` explicitly with the default `bearerTokenType: "id_token"`, include `offline_access` yourself to keep silent token refresh.